`autoMemoryDirectory`, the Claude Code key that relocates auto memory, is allowed in all four settings files: user (`~/.claude/settings.json`), project (`.claude/settings.json`), local (`.claude/settings.local.json`) and the managed settings an organization deploys. One condition applies to two of them. A value from project or local settings is honored under the same workspace trust rule as hooks. The reason is that a cloned repository can supply those two files.